**A subagent's tool call has been sitting in my pending list for ages, and no result event ever came. Am I missing something in Managed Agents?**

Possibly the call is already closed. When the Claude Managed Agents (beta) server closes a subagent's call, the session stream can show only the status of that subagent's thread. Watch the thread status events and drop pending calls with the matching `session_thread_id`. In TypeScript, with `calls` as your map of pending calls:

```typescript
function dropThread(threadId: string) {
  for (const call of calls.values()) {
    if (call.session_thread_id === threadId) calls.delete(call.id);
  }
}
```

Call `dropThread(event.session_thread_id)` on every `session.thread_status_terminated` event. Call it on `session.thread_status_idle` too, but only when `event.stop_reason.type` is not `requires_action`; with `requires_action`, keep the thread's calls.